**Entra errors `AADSTS53000` and `AADSTS53003`**

`AADSTS53000` or `AADSTS53003` can appear when Claude calls Microsoft 365 through the Microsoft 365 connector in Claude Desktop (Claude for Government). A Conditional Access policy requires a compliant or managed device, and either sign-in fell back to the browser because brokered sign-in (the operating system's account picker) is unavailable, or the device does not satisfy the policy's grant control. Meet the brokered sign-in requirements for the member's platform, confirm that the device satisfies the grant control (marked compliant, or hybrid joined), and restart Claude Desktop. If the error returns, the member selects **Disconnect**, then **Connect**.